**Why a Cowork plugin anchors its file path to the working folder**

In Cowork, plugins run from a plugin cache directory, and there especially an agent's working directory may differ from the user's project root. A path taken from the current working directory can therefore point somewhere other than the user's project. For this reason Claude is instructed to confirm the user's working folder path first and to place `.claude/brand-voice-guidelines.md` inside that folder. The instruction comes from the guideline-generation skill, which creates brand voice guidelines in Tribe AI's Brand Voice plugin.